Fatima is a platform engineer whose build machines prove their identity to Google Cloud with certificates. She assumes that running Claude Code on them will need a wrapper script to fetch tokens.

She can skip the script. On Google Cloud's Agent Platform (formerly Vertex AI), Claude Code relies on standard Google Cloud authentication. It also supports X.509 certificate-based Workload Identity Federation, which it reaches through the same Application Default Credentials chain. To use it, Fatima sets `GOOGLE_APPLICATION_CREDENTIALS` to the path of her credential configuration file:

```bash
export GOOGLE_APPLICATION_CREDENTIALS=/path/to/credential-config.json
```

The path shown is a placeholder for wherever her own file lives. The project that receives requests still comes from `ANTHROPIC_VERTEX_PROJECT_ID`, even if the credential file names another one.